Two friends are starting side projects. One is writing a chatbot, the other a note-taking app, and they want the chatbot to read the notes. They are unsure which piece each of them should build and whether they need anyone's permission.

The Model Context Protocol (MCP) splits the work into two sides. AI agents and chatbots, like Claude, create MCP Clients. Applications, like Notion, Canva or Figma, make their tools and data available through MCP Servers. So the chatbot developer builds a client, the note-taking developer builds a server, and the client connects to the server. Because MCP is open-source, anyone can build either an MCP Server or an MCP Client. The Model Context Protocol documentation walks through how to build with MCP, and Anthropic notes that building a custom server requires TypeScript or Python knowledge.